Marina operators sign up for a berth-inquiry assistant and agree to pay for Claude themselves. Designing the database, the developer wonders what actually joins a marina's Claude account to the record for that marina, and when an identifier for that join becomes available.

In Linked billing on Claude Platform, that join is called a connection: the record that ties the customer's Claude organization to one of your user profiles. Its identifier, the connection ID, arrives at link time. The code exchange that completes the link returns it together with the customer's OAuth tokens. The handler for the code exchange is therefore where the developer saves the connection ID against the marina and puts the tokens in a secret store. Both are prerequisites for calling Claude with the marina's own credential. Claude Platform OAuth, which issues the tokens, is a Beta Service and can change.